Managing feature flags on Railway from a conversation with Claude relies on four tools, each named for an operation on flags. The name list-feature-flags is plural, while get-feature-flag, set-feature-flag, and delete-feature-flag use the singular. Their reach is limited to the projects and workspaces that the user's Railway account can access. All four belong to the Railway connector, listed in the Claude marketplace.